# Forum thread: "Can I pin a workflow to the three agents I already tuned?"

**priya_builds:** I'm on Claude Managed Agents (beta) with the `multiagent_20261001` type. I spent a week tuning three translation agents. I want workflow runs to use those and nothing improvised. Which setting does that?

**Accepted answer:** A workflow, the program your agent writes to run many agents in phases, draws on two pools. One is the existing agents you name in `workflows.predefined_agents`, with a cap of 20 and the same entry forms as `subagents.predefined_agents`. The other is agents the workflow defines itself, allowed while `workflows.inline_agents` is enabled, which is the default. Fill the first pool and close the second:

```python
multiagent={
    "type": "multiagent_20261001",
    "workflows": {
        "type": "enabled",
        "predefined_agents": [...],   # your three agents; at least one is required
        "inline_agents": {"type": "disabled"},
    },
}
```

**priya_builds:** They're already in my roster. Can I leave that list empty?

**Accepted answer:** No. The roster is not a source for workflows, and disabling `workflows.inline_agents` with no agent in `workflows.predefined_agents` makes the request a 400.

**priya_builds:** Does that switch also stop the main agent from inventing helpers outside a run?

**Accepted answer:** That has its own switch. Direct delegation lives under `subagents`. The agent can hand work to its optional roster, `subagents: {"type": "enabled", "predefined_agents": [...]}` (again up to 20), and also to agents it defines itself for as long as `subagents.inline_agents` stays at its default of `{"type": "enabled"}`. Set it to `{"type": "disabled"}` to limit delegation to the roster. The matching validation applies: if `subagents.predefined_agents` then holds no agent, you get a 400.

**moderator:** A reminder for Amazon Bedrock users: `multiagent` there takes only the `coordinator` type.